**Q: We'll build several agents for one business unit. Am I right that the platform underneath should be designed with the first one and then reused?**

That matches the approach of Anthropic's forward deployed engineering (FDE) team. In its playbook, the agent platform has three parts: the MCP servers that connect the agent to the company's systems, the runtime the agent runs in, and the supporting infrastructure around them. On a first build, the team typically designs these alongside the use case, because they are hard to get right in the abstract. After that the platform should carry over, so each new agent in the same business unit builds on it instead of redesigning it.